**What comes back after archiving a vault in the Claude API**

After a request to archive a vault succeeds with a 200 status, the body describes the vault itself, a store of credentials that agents use in sessions. The sample body includes an `id` such as `vlt_011CZkZDLs7fYzm1hXNPeRjv`, a `display_name`, a `metadata` object such as `{"environment": "production"}`, and a `type` equal to `"vault"`. It also carries `archived_at`, `created_at` and `updated_at`. The object returned by this beta endpoint, Archive a Vault (`POST /v1/vaults/{vault_id}/archive`), is named `BetaManagedAgentsVault`.